Exact doses, not percentages, are how a trial's escalation scheme and regimen should be written where escalation applies. The protocol also gives the criteria for escalating, any minimum wait before moving a participant up to the next dose or dose range, and whether someone responding well would go on to even higher doses. This guidance is in Dosing and Administration (Section 6.1.2) of the FDA Clinical Protocol Template, an asset of Anthropic's clinical-trial-protocol skill in anthropics/healthcare.